`/data` is the directory where the container in the Claude Cookbook recipe "Hosting your agent" persists state for its Python Claude Agent SDK agent. It holds the session transcripts and, next to them, the map from callers' session IDs to the SDK's internal session IDs. In the docker-compose setup of Tier 1b, the hybrid server tier, the host folder `./sessions` is mounted at `/data`, which lets the transcripts survive restarts.